Daniel is an office administrator at an accounting firm, and colleagues keep asking him how to use Claude for their presentations. He has no time to write a how-to guide, and he knows that nobody will sit through an hour of training during tax season. He needs something brief to send around.

The Claude Academy tutorial "Building a PowerPoint with Claude" fits. It is a 4-minute video on the basics of Claude for PowerPoint (also called Claude in PowerPoint), the product that lets people build and edit presentations without leaving PowerPoint. The video covers three things: creating a new deck from a prompt, editing slide content, and keeping everything on-brand from the start. Daniel can share this link with the team: https://academy.claude.com/tutorials/building-a-powerpoint-with-claude